`eu` and `us` are multi-region Vertex AI endpoints that Claude Desktop began supporting in third-party (3P) deployments with v1.21459.0, released 2026-07-14. The release described these two endpoints as required for using the newest models with EU and US data residency through Vertex AI.